The currency and locale rule in Anthropic's Small Business plugin says what a skill does when the locale fields are missing. The skill asks once, in one question: "Which country is the business in, and what currency do you invoice in?" It stores the answer in the `## Business context` block so the question never comes up again. If the owner is mid-task and would rather store it later, the skill runs with the answer for that session and does not block the deliverable. Guessing a country from a vendor is forbidden, since a Xero org is not automatically Australian and a QuickBooks company is not automatically American.